A technical lead named Fatima must explain to her manager, in one slide, the trade-off between running a new integration on each developer's machine and hosting it centrally. The best practices reference in the mcp-builder skill, in Anthropic's anthropics/skills repository, compares the two MCP transports, the channels through which clients and servers communicate, on four criteria. For stdio, deployment is local, it serves a single client, complexity is low, and it is not real-time. For streamable HTTP, deployment is remote, it serves multiple clients, complexity is medium, and it is real-time. Fatima's slide shows that central hosting over streamable HTTP brings several clients and real-time behavior, with complexity rising from low to medium.